**Which server mistakes put enforcement at risk**

An event-staffing company is rewriting its prompt-screening server, and the developer wants a test list of the failures that could get it cut off.

Under Claude Enterprise Inference hooks, an AI security server returns allow or deny verdicts. Sustained failures trip a circuit breaker, after which the server isn't contacted and the **Failure handling** choice applies. Four `webhook_error` types count toward it:

- `DlpWebhookTimeoutError`: no verdict arrived within the configured timeout.
- `DlpWebhookStatusError`: the status was anything other than 200, a redirect included.
- `DlpWebhookResponseError`: a 200 whose body isn't a valid verdict or is larger than 64 KiB.
- `DlpWebhookDisallowedAddressError`: the URL's host is `localhost`, an IPv6 address, or a private or internal IP address.

Shadow mode, where the server gives verdicts on live traffic and a deny blocks nothing, is the exception: no error counts toward the breaker there.